**Q: Fields for one MCP server entry when creating a Managed Agents agent?**

There are three. In the Claude Managed Agents Create Agent request (POST `/v1/agents`, beta, sent with `anthropic-beta: managed-agents-2026-04-01`), every item in `mcp_servers` has a `type`, a `name` and a `url`:

```json
"mcp_servers": [
  {"type": "url", "name": "tickets", "url": "https://mcp.example.com"}
]
```

The `type` is always `"url"`. The `name` runs from 1 to 255 characters, must be unique within the array, and is the handle that `mcp_toolset` configurations use to point at the server. The `url` is the MCP server's endpoint and can be up to 2048 characters. Remember to add an `mcp_toolset` in `tools` for each server, because a server without one is rejected.